"Custom UI Architecture — How It Actually Works" is a concepts page in the Zoom plugin, a partner-built Claude plugin kept in the GitHub repository anthropics/knowledge-work-plugins. It belongs to the plugin's Zoom Meeting SDK (Windows) skill, under the category Concepts, and explains how the SDK draws video inside a meeting window that the app itself creates. The page lists one prerequisite, the SDK Architecture Pattern page (`sdk-architecture-pattern.md`).